**The `contracts` skill**

`contracts` is a skill in Claude for Healthcare, the plugin Anthropic publishes in the anthropics/healthcare GitHub repository. It answers questions across a corpus of contract documents, meaning a whole collection of them, and its answers come with verified citations. The plugin's README names payers and providers as the audience. As with every component of the plugin, the skill is experimental and under active development.